The TomTom Maps MCP Server in the Claude marketplace includes four tools for routing and traffic: `tomtom-routing`, `tomtom-reachable-range`, `tomtom-ev-routing` and `tomtom-traffic`. It also has two for maps and visualization, named `tomtom-dynamic-map` and `tomtom-data-viz`. These six are the final entries in the list of 15 tools on the TomTom Maps plugin page.